**Shared tokenizer, possibly different totals**

The tokenizer, which turns text into tokens, is identical across Claude Sonnet 5.6, Claude Sonnet 5.5, Claude Sonnet 5 and Claude Haiku 5.5. A shared tokenizer doesn't guarantee equal usage, though, since the API can add a different number of tokens for the system prompt and tools on Claude Sonnet 5.6. To find the size of the difference, compare token usage on a few whole requests.